Before delivering a finished soil report, a vineyard consultant's app checks how recently the conversation was active and skips error handling if it was within the last minute. The developer also hopes to find out in advance which conversations will take a delayed answer.

Neither shortcut holds on a message thread in the Claude Messages API. A continue request, meaning any request after the create request, can return a 404 error with the code `thread_not_found` when it sends an async tool result, and this can happen on a thread that was just used. Some threads accept no late results (results sent after a call's first answer) at all, and this error is the only signal of that. Every send of a late result therefore needs a handler for `thread_not_found`, which replays the conversation in a new create request that includes the result.